Beta coverage in the session endpoints of Anthropic's Compliance API applies to these products:

- Claude Science
- Claude in Chrome
- Claude Tag
- the new projects experience
- the Claude add-ins for Google Docs, Google Sheets, and Google Slides

The maturity level is set by product. For Cowork, Claude Code, and Claude for Microsoft 365 sessions, the local session endpoints and the remote session endpoints are stable.